**Worked Example: Fading Scaffolds on a Below-Tier History Worksheet**

Suppose a teacher asks for a tiered version of a primary source lesson through Anthropic's `k12-lesson-differentiation` skill and supplies no formative assessment data. The skill's social studies reference then has Claude assume a default profile for the Below tier: content vocabulary gaps are likely and a sourcing routine is not yet internalized, so the supports are a guided annotation frame plus a word bank.

Rule R7 requires each level's worksheet to sequence tasks with progressive cognitive demand. For the Below tier it limits embedded scaffolds, meaning supports printed directly on a task:

| Task | Embedded scaffolds | Pattern |
|---|:-:|---|
| Task 1 | Up to 2 | Scaffolded |
| Task 2 | Up to 1 | Guided |
| Task 3+ | 0 embedded | Independent |
| Exit ticket | 0–1 | Mastery check |

Under this pattern, Task 1 might carry the annotation frame and a sentence support, Task 2 might keep only one of them, and Task 3 would carry neither. The aim is a true fade of 2 → 1 → 0. Cosmetic variation across uniformly dense tasks does not meet the rule.

Task 3 says nothing about the missing frame. Rule R6 tells Claude not to announce scaffold removals, so a line such as "Try it without the organizer" or "(No annotation frame this time)" is left off the page, and the scaffold simply does not appear.

Some supports are not special to this worksheet. The skill's silent defaults put Universal Design for Learning (UDL) features, namely sentence stems and a vocabulary glossary, in all three student worksheets, not the Below worksheet only. The same defaults set three tiers (below / at / above) and cover the full lesson, meaning all phases plus the exit ticket.